**Q: Functionize MCP plugin for Claude: what address does it connect to?**

It connects to `mcp.functionize.com`. The Functionize MCP plugin, listed in the Claude marketplace on claude.com, includes a connector named Functionize, and the listing's "What's included" entry for it reads "Connects to mcp.functionize.com". The plugin's stated purpose is connecting Claude to the hosted Functionize MCP server, and the Functionize connector is the included item that names an address. The other items in the plugin are its bundled skills for driving that server.